**Stop, undo and shut-down buttons for an agent UI**

Fatima is adding buttons to an editor plug-in built on the TypeScript Agent SDK, covering stop, undo edits, cancel a task and end the session. So far she kills the whole process.

The `Query` object returned by `query()` has control methods for this:

- `interrupt()` interrupts the query, in streaming input mode only.
- `rewindFiles(userMessageId, options?: { dryRun?: boolean })` restores files to their state at that user message and requires `enableFileCheckpointing: true`.
- `streamInput(stream: AsyncIterable<SDKUserMessage>)` takes a stream of user messages.
- `stopTask(taskId)` takes a task ID.
- `backgroundTasks(toolUseId?)` resolves to a boolean.
- `close()` returns `void`, not a Promise, so there is nothing to await.

With `q` as her `Query` object and `userMessageId` as the message to return to:

```typescript
const preview = await q.rewindFiles(userMessageId, { dryRun: true });
q.close();
```

`dryRun: true` previews the changes.